A customer-support bot on the Claude API already works harder on tricky turns and less on routine ones. It does this with per-message effort, which changes how many tokens the model spends for particular user turns while keeping the cached prefix. Now its developer also wants to skip reasoning to make replies quicker.

These two ideas can collide. The settings that turn thinking off, or turn off only up-front thinking (the reasoning before the first visible output), may not combine with per-message effort. The settings are also accepted only by some models and at some effort levels.

Before stacking them, the developer should read the current per-message effort documentation, which says which combinations are restricted. Where the pair is ruled out for the bot's model, the developer picks one of the two, comparing each on the eval for seconds and for quality.